**Q: The MCP Auth IG liked my proposal on the call, so it's accepted now, isn't it?**

No. The Authorization Interest Group of the Model Context Protocol (MCP) does not accept SEPs (the proposals that go through MCP's SEP process) or extensions. Its role is to give feedback and signal support. Sponsorship of a SEP follows the SEP guidelines, and acceptance remains with Maintainers and Core Maintainers. The warm reception can still be drawn on later, because the group's rough consensus is recorded in meeting notes for sponsors and Core Maintainers, but the decision itself is made outside the Interest Group.